**Q: I enabled our federation rule for a workspace in the Claude API and got a 200 back, so I assumed everything was validated. But token exchange into that workspace is being rejected. It works fine in the default workspace. What did I miss?**

A 200 from the beta Add Federation Rule Workspace endpoint (`POST /v1/organizations/federation_rules/{federation_rule_id}/workspaces`) doesn't prove the setup is complete. At enablement, the Claude API does not check whether the rule's target service account is a member of the workspace. Membership matters later: token exchange into that workspace is rejected unless the target service account is a member. Your default workspace works because the target is implicitly a member of it. For the other workspace, check the service account's membership, since enabling the rule will succeed whether or not it belongs there.